Pratham, the education nonprofit, chose Claude for its Anytime Testing Machine practice assessment system after running evaluations across multiple models. Sravana Chandra, AI Lead at Pratham, explained the decision: "Claude did consistently well across tasks including question generation, checking the quality of generated questions, grading, and feedback." Chandra added, "This, along with Anthropic's focus on safety and responsible AI, led us to choose Claude over other LLMs."